To see how much prepaid credit remains on a Claude Pro, Max, Ultra, or Team plan, check the usage dashboard. The amount shown there shrinks when Claude use goes past what the plan includes. That figure is the usage bundle balance, made up of the discounted usage credits that were purchased ahead of time.